**Still charged by Apple after a personal Claude account closed**

Charges from Apple continue after a personal Claude account closes under an Enterprise domain claim unless the user stops them. The fix is on the iPhone or iPad: in the Settings app, tap your name, go to "Subscriptions," select the Claude plan, and choose "Cancel Subscription." Anthropic is unable to perform this cancellation or issue the refund itself. The situation applies to Pro, Max, and Ultra plans purchased through the Apple App Store.